Between self-hosted Claude Code sessions and the services they call, an organization can place a Linux program that runs in its own network and handles the requests passing from one side to the other. That intermediary, in beta since Anthropic's announcement of December 18, 2026, is called the self-hosted Agent Proxy for Claude Code.